To see one month of Claude Enterprise spend split by claude.ai project and by cost code, store an Analytics API key in the `ANTHROPIC_API_KEY` environment variable and pass two group-by values, one for the project ID and one for the project tag. In the tag value, only the bracketed key `cost_code` is yours to replace; `claude_project` is fixed text. The Python SDK method for this beta Usage and Cost Analytics API report is `cost.list` under `client.beta.organization.analytics`.

```python
client = anthropic.Anthropic()
rows = client.beta.organization.analytics.cost.list(
    starting_at="2026-11-01T00:00:00Z",
    ending_at="2026-12-01T00:00:00Z",
    group_by=["claude_project_id", "tags.claude_project[cost_code]"],
    limit=1000,
)
```